**I have a Zoom whiteboard link with a jumble of letters in the middle and a long number at the end. Which piece do I pass to Zoom Whiteboard MCP?**

Pass the piece that follows `/wb/db/`. The Whiteboard MCP reference in the Zoom plugin, a partner-built Claude plugin in anthropics/knowledge-work-plugins, says the MCP-facing `whiteboard_id` matches that URL segment. A link has this form:

```text
https://us05whiteboard.zoom.us/wb/db/<whiteboard_id>/p/<number>
```

In the reference's example, `https://us05whiteboard.zoom.us/wb/db/6iktP8hJT3e5qaCuwFuAGg/p/180968285929472`, the correct `whiteboard_id` is `6iktP8hJT3e5qaCuwFuAGg`. The numeric segment after `/p/`, which is `180968285929472` in that link, is not the Whiteboard MCP identifier.